`--no-session-persistence` is a Claude Code flag for `-p` sessions, meaning sessions run with `claude -p`. Passing it skips writing the session's transcript. The TypeScript Agent SDK has an option for the same job, `persistSession`, which skips the transcript when you set it to `false`. Neither one prevents every write: some session files are still saved to disk, such as debug logs while debug logging is on.